**Q: When Claude for Financial Advisors builds a new portfolio in something like BlackRock Advisor Center, does it look up each ticker one at a time?**

No. The /pre-meeting skill in Anthropic's Claude for Financial Advisors plugin tells Claude to pass the whole set of positions to the platform's security search in one batched call, rather than one call per ticker. This happens when the skill is building a new saved portfolio on the portfolio analytics platform, of which BlackRock Advisor Center is the example. Claude re-keys today's holdings into that portfolio, and every position has to be resolved through the security search first. The step belongs only to the new-portfolio branch, so a run that analyzes a portfolio already saved on the platform doesn't go through it.